### Is Access Transparency complete from the first minute?

*I figured that once EFS is on, every staff access gets logged right away. Safe assumption?*

No, there are two gaps. Access Transparency turns on permanently when a Claude Platform workspace gets Enterprise Frontier Safeguards (EFS), and it records when Anthropic personnel access covered data.

The first gap is at the start: the feature might record nothing for up to 2 hours after it turns on. An empty record from that window tells you little.

The second gap affects reused workspaces. If you turn EFS on for an existing workspace that carries traffic, some requests can stay outside Access Transparency's coverage for as long as they're kept. Waiting 2 hours doesn't close that gap, because it lasts for the life of those retained requests.